**Does the Anthropic Python SDK include anything to limit which files the browser toolset can upload? My browser runs in its own container.**

Yes. `BetaLocalFilePolicy`, imported from `anthropic.tools.browser`, is the `file_policy` that the SDK ships for `browser_toolset_20260801`. A file policy is the check the SDK runs on `file_upload` before the call reaches your driver.

```py
from anthropic.tools.browser import BetaLocalFilePolicy

file_policy = BetaLocalFilePolicy(upload_roots=["/task/uploads"], download_dir="/task/downloads")
```

The container matters here. `BetaLocalFilePolicy` judges paths on the machine that runs the SDK, not inside the browser's container, so mount the upload roots at the same path in both places: `/task/uploads` on the SDK's machine must be `/task/uploads` for the browser. A hosted browser cannot mount your upload roots, so in that case refuse path uploads and use `document_ids`, or check paths where the browser runs.